A developer runs a customer support chatbot for an online furniture store on the Claude API. Shoppers complain that answers take too long, and the finance lead has also asked why the monthly bill keeps climbing. The developer has been tweaking settings by hand without knowing which problem each tweak helps.

The Claude API skill has a subcommand aimed at the slow answers:

```
/claude-api latency-optimize
```

It works on cutting the time per completed task. Anything typed after the subcommand, such as a path, a target or a question, is read as the request. Spend has its own sibling workflow, `cost-optimize`. Because this store cares about both the wait and the bill, results should be compared on both seconds and dollars, with both columns carried in every table. That way a change that shortens the wait by paying more shows its price beside its gain.